After a merger, a site reliability engineer inherited a mix of monitoring products. One team charted in Grafana, another used Datadog, and a third kept its data in Splunk. He wondered whether he could ask questions of these tools from his editor.

In the AWS Agents for DevSecOps plugin for Claude Code, AWS Ops Agent runs telemetry queries across five named tools: Grafana, Datadog, Splunk, New Relic and CloudWatch. Telemetry is the data that running systems emit about themselves, such as logs, metrics and traces. His three products are all on that list, and the plugin queries the observability tools that a user has connected.

He would install the plugin, configure his AWS credentials, and ask in ordinary language. An example prompt from the plugin's listing is "What's alarming in my Grafana dashboards?"